**Running tools until Claude Sonnet 5.5 gives a final answer**

Code that gives Claude tools has to keep executing them and sending follow-up requests for as long as Claude asks for them. The Claude Cookbook's Python example of extended thinking with tools on `claude-sonnet-5-5` handles this with a loop in place of a one-time check. After the first request to the Claude Messages API, it seeds the history with the user message and tests the response's stop reason before every round:

```python
full_conversation = [user_message]
while response.stop_reason == "tool_use":
    ...  # run tools, extend full_conversation, call client.messages.create again
```

The condition that keeps the cycle going is `response.stop_reason == "tool_use"`.